`anthropic-beta` and `anthropic-workspace-id` are the two conditional headers on raw HTTP requests to the Claude API. The first, `anthropic-beta`, holds beta feature IDs and is needed when the request uses beta features. The second, `anthropic-workspace-id`, holds a workspace ID beginning with `wrkspc_` and is needed when the API key is scoped to the whole organization. Only the workspace header has an exception: Admin API requests refuse it. Both headers are additions to the basic set of `Content-Type`, `x-api-key` and `anthropic-version`.